**I want to compare my deployment against the pre-move Slack × Claude Managed Agents code. It should still be reachable in the cookbooks git history at some commit, correct?**

Correct. The last version of the Slack × Claude Managed Agents app code that lived in the `anthropics/claude-cookbooks` repository is at commit `a97b9a2`, in the `managed_agents/slack` directory. This link uses the full hash:

```
https://github.com/anthropics/claude-cookbooks/tree/a97b9a2dc300635f0c26b5e05d0b54bbe0279ee5/managed_agents/slack
```

The example has since moved to `anthropics/claude-quickstarts` under `managed-agents/slack`. When comparing, expect the old version's conventions to differ from the new ones: it used `bun run setup`, the `/cma-webhook` route and `.env.local`, whereas the new one uses `./agents/setup.sh`, `/managed-agents/webhook` and `.env`.